**The console says Zoom Meeting SDK Web resources are "Blocked by CORS policy". How do I get them to load?**

The Meeting SDK Web troubleshooting guide in the partner-built Zoom plugin (anthropics/knowledge-work-plugins) gives two fixes for blocked SDK resources. One is to point `ZoomMtg.init()` at a helper page through the `helper` option:

```javascript
ZoomMtg.init({
  helper: './helper.html',
  // ...
});
```

The other is to configure a Content-Security-Policy (CSP) header that allows Zoom's domains for scripts and for connections, including WebSocket connections over `wss://`:

```
Content-Security-Policy: 
  script-src 'self' 'unsafe-inline' 'unsafe-eval' https://zoom.us *.zoom.us blob:;
  connect-src 'self' https://zoom.us https://*.zoom.us wss://*.zoom.us;
```